`Verified` lines are the output to count after running the cosign script on a Claude Enterprise MCP tunnel release. The script loops over the chart, `tunnel-gateway` and `tunnel-client`, and for each reference in `REF` it runs this, where `"$@"` holds the certificate options:

```bash
cosign verify "$@" "$REF" > /dev/null &&
  cosign verify-attestation --type slsaprovenance1 "$@" "$REF" > /dev/null &&
  echo "Verified $REF" || exit 1
```

Three lines mean that you can deploy by those digests, copying the release to a private registry if you use one. Any smaller count means the release must not be deployed.